Before touching live data, Samuel wants a mock reply for testing the part of his help desk tool that refuses staff requests for connectors.

He can copy the example 200 response of the Claude API's Deny Connector Request endpoint, `POST /v1/organizations/connector_requests/{directory_connector_id}/deny`:

```json
{
  "blocked": true,
  "connector_id": "connector_id",
  "created_at": "2019-12-27T18:11:19.117Z",
  "directory_connector": {
    "id": "id",
    "description": "description",
    "directory_url": "directory_url",
    "name": "name",
    "type": "directory_connector",
    "url": "url"
  },
  "latest_requested_at": "2019-12-27T18:11:19.117Z",
  "resolution_id": "resolution_id",
  "resolved_at": "2019-12-27T18:11:19.117Z",
  "resolved_by": {
    "email_address": "email_address",
    "name": "name",
    "type": "user_actor",
    "user_id": "user_id"
  },
  "status": "approved",
  "type": "connector_request"
}
```

The object's `type` is `connector_request`, and it has no top-level `id`, because it is addressed by `directory_connector.id`. The values, including `status`, are sample values that show the shape. Real calls need `anthropic-beta: ce-connectors-2026-09-16`. The beta Connectors API is for Claude Enterprise organizations only, not Claude Platform (Claude Console) organizations or those with HIPAA readiness enabled.